**Attaching an `image` block to an action result**

The `image` content block is mandatory only for `screenshot` and `zoom` in Claude's browser use tool (`browser_toolset_20260801`), but your executor, the code that carries out Claude's calls, may include one elsewhere by choice. The usual content is a screenshot captured once the action has finished, which delivers the outcome to Claude with no extra `screenshot` call. Four members are excluded: `new_tab`, `list_tabs`, `switch_tab`, and `close_tab` each return exactly one `browser_state` block, so their results have no room for a picture.